**`claude_code_key_creator_not_member` and `organization_on_hold`**

`claude_code_key_creator_not_member` and `organization_on_hold` are both on the list of specific error codes for Download File, the Claude API endpoint that downloads a file's content at `GET /v1/files/{file_id}/content` (beta Files API). Each one is returned with HTTP status 400, and each shows up in the response body under `error.details.error_code`.